The OAuth app is how a product is registered with Anthropic for Claude Platform OAuth, a beta service. It is created in the Claude Console by an Admin of the developer's Claude organization, and it supplies the product with a client ID. When customers reach Claude's approval page, they see three things about the app: its name, its logo, and what it asks for.